To start matching client names, a developer at a furniture-assembly-guide service needs Anthropic's roster of companies that qualify for no data retention. She messages the admin: "Just click accept on the agreement so I can download it."

She is right about what unlocks it. Anthropic's eligibility list for zero data retention (ZDR) becomes available only after the company accepts the **Platform Zero Data Retention terms** in the Verification Portal. The timing carries a risk, though. Accepting too early can give ZDR to end customers, the furniture makers using the service, who aren't eligible. On the models the check covers, those customers must get standard data retention. Before clicking, the admin should read Anthropic's instructions on separating eligible traffic from other traffic. If the service offers ZDR from more than one Claude Platform organization, traffic in all of them gets separated before anyone accepts.